**Telling a skill command from an MCP prompt in a Claude Code hook**

A hook script sometimes needs to know whether the command a user typed in Claude Code is a skill or custom command, or a prompt supplied by an MCP server. The value `slash_command` marks the first kind and `mcp_prompt` marks the second, and both arrive in `expansion_type`. That field is part of the input to `UserPromptExpansion` hooks, together with `command_name`, `command_args`, `command_source`, the `prompt` string and the common input fields.